Memory stores add requirements of their own to the host of a self-hosted Claude Managed Agents (beta) worker. The base requirements, a Linux or macOS host with `/bin/bash` plus whatever the chosen SDK worker needs, do not cover them. The worker keeps a local copy of each attached memory store under `/mnt/memory/<store>/`, one directory per store. On macOS, you must prepare the host before the worker can use memory stores at all.